The SWA Agent, part of Idira Secure Workload Access (SWA), decides where SWA-based authentication to the Claude API is possible: anywhere the agent runs. That covers Kubernetes pods, virtual machines and bare-metal hosts. SWA issues the workload a JWT-SVID, a short-lived JSON Web Token carrying its SPIFFE ID. The workload then exchanges that token through Workload Identity Federation (WIF) and receives an Anthropic access token for its Claude API calls.